A small studio makes a text-adventure game in TypeScript. Each room description is fetched whole from Claude, and the designer fakes a typewriter effect by revealing the finished text on a timer, so players still wait before the first letter appears.

Streaming on the Claude API replaces the trick. In the TypeScript SDK, `client.messages.stream()` starts a streaming request and takes `model`, `max_tokens` and `messages`. The value it returns is consumed with `for await`, one event per pass.

```typescript
import Anthropic from "@anthropic-ai/sdk";

const client = new Anthropic();

const stream = client.messages.stream({
  model: "claude-opus-5-6",
  max_tokens: 64000,
  messages: [{ role: "user", content: "Describe a flooded library" }],
});

for await (const event of stream) {
  console.log(event.type);
}
```

Each `event` has a `type`, such as `content_block_start` or `content_block_delta`, and the game's code decides which types to display.